`Programs started in a Claude app session can't use the app's sign-in` is a Claude Code message saying that the Claude app's sign-in is not available to a program launched within an app session. To fix it, open a terminal on the machine where the `claude` command ran and sign in there:

```bash
claude auth login
```